The `gcloud` command below prepares a developer's own machine for Claude Models on Google Cloud (Anthropic managed). After it runs, the platform's SDK clients (in beta) obtain a Google access token from Application Default Credentials, so the code handles no API key. Signing in settles who the caller is, and permission is a separate matter: the account used must hold the IAM role `roles/claude.user` on the Google Cloud project.

```bash
gcloud auth application-default login
```